A gardening-advice agent has two ways to look things up: the platform's own web tools and a seed supplier's server, which offers a page-fetching tool of its own. The developer adjusted the web settings on the first and expected the supplier's tool to follow them.

It does not. In Claude Managed Agents, the web settings available on the built-in `web_search` and `web_fetch` tools do not apply to tools that come through the beta MCP (Model Context Protocol) connector. The entry format differs as well: unlike entries in the built-in agent toolset, an entry in an `mcp_toolset`'s `configs` array takes no `type` field. What the developer can set per MCP tool is `name`, `enabled` and `permission_policy`. If the supplier's fetching tool is unwanted, an entry with its bare name and `"enabled": false` switches it off.